Each timestamp in Chain 5 of Anthropic's claude-for-manufacturing plugin is meant to be written by the skill that owns the event, and the supplier-caused flag contract says only one arrangement achieves that. The flag holds the two stamps already in existence at the moment of emission. The third is added by the consumer, `supplier-quote-request`, in its own sourcing record when it acts, since writing into a received payload would reverse the flow of data. The stamp intentionally kept off the contract is `rfq_issued_at`.